**Auto mode classifier in Claude Code: force push and commands that discard work**

Claude Code's auto mode classifier, the model that reviews actions instead of prompting you, blocks force pushes by default. It also blocks these six git commands:

```bash
git reset --hard
git checkout -- .
git restore .
git clean -fd
git stash drop
git stash clear
```

For these six, the classifier presumes that running the command would discard uncommitted changes.